A bicycle shop's support chat runs on Claude Fable 5.2. Once a customer's serial number shows an active warranty, the assistant should stop suggesting home repairs and book a service visit. The developer's first plan is to swap in a different system prompt at that moment and resend the history.

That plan risks a 400 error. Claude Fable 5.2 returns one when a request fails the prefix check, and resuming a conversation after changing `system`, `tools`, or an earlier message can fail it.

Two routes avoid the problem. The first is to write the warranty instructions into the newest turn, leaving everything before it as it was. The second, open only where mid-conversation system messages are available, is to append a system message carrying those instructions to the conversation. Either way, the original `system` value stays untouched.